"Computed, not stored" is the status of a day record in the morning-plant-pulse skill of Anthropic's Claude for Manufacturing plugin until a `set` has returned in the current run. The records come from `day_records.json`, which the compute engine `pulse_compute.py` writes, but being computed does not make them stored. On a run that could not publish, the skill tells Claude never to write that a day "is stored" or "was saved".